**Google Cloud constraints to check for EFS customer-owned storage**

These five organization policy constraints affect the bucket setup for Enterprise Frontier Safeguards (EFS), in beta on Claude Platform, when the bucket is on Google Cloud Storage:

| Constraint | What the setup needs |
| --- | --- |
| `constraints/cloudkms.allowedProtectionLevels` | Allows `HSM` |
| `constraints/gcp.resourceLocations` | Allows the bucket's region |
| `constraints/storage.softDeletePolicySeconds` | Allows 0 |
| `constraints/gcp.restrictCmekCryptoKeyProjects` | Allows the bucket's project |
| `constraints/storage.retentionPolicySeconds` | Doesn't apply to the project |

Review them during the policy check, before you apply the Terraform setup file that creates the bucket and its key.